Rings sold by a custom jewelry shop have room for 20 engraved characters. The shop's chat assistant passes the customer's inscription to an engraving-order tool, and the developer put a length limit in that tool's schema and turned on `strict: true`. One order still came through at 31 characters.

Strict tool use on the Claude API guarantees schema validation on tool names and inputs, but some values fall outside what the API enforces. String lengths are not enforced, and neither are some nonstandard schema keywords. The gap is the same for both structured outputs features: strict tool inputs and JSON outputs (`output_config.format`).

These checks belong in the shop's own code. The tool handler should count the inscription's characters before placing the order and reject text that runs over. Any rule expressed through a nonstandard keyword deserves the same application-side validation.